**Actions in Zoom CRC and address book scopes**

The action is the second colon-separated part of a Zoom granular OAuth scope. In the Zoom plugin's granular scopes reference, the Conference Room Connector (CRC) scopes and the Contact Center address book scopes use four actions, each tied to a type of endpoint. Get and List endpoints take `read`, Create endpoints take `write`, Update endpoints take `update`, and Delete endpoints take `delete`. "Create a Managed Room", for instance, maps to `crc:write:room:admin`, while "Delete an address book" maps to `contact_center:delete:address_book:admin`.